**Troubleshooting: MCP sampling with tools on a Gemini-backed client**

These entries concern a Model Context Protocol client that fulfils `sampling/createMessage` requests (a server asking for a model response) through the Gemini API. They follow SEP-1577, created 2025-09-30. That proposal is Final and kept as a historical record, and its remarks describe the Gemini API as it stood then.

**Tool results are paired with the wrong calls.** In sampling, a result points back to its call by id:

```typescript
interface ToolResultContent {
  _meta?: { [key: string]: unknown };
  type: "tool_result";
  toolUseId: string;
  content: ContentBlock[];
  structuredContent: object;
  isError?: boolean;
}
```

Gemini had no concept of a tool call id. It required results in exactly the same order as the tool use parts. The proposal suggested that an implementation could generate the ids itself and use them to put results back in order when needed.

**Results have no matching role.** Sampling places `ToolResultContent` in user messages. Gemini used a `function` role, similar to OpenAI's `tool` role.

**A server sends `toolChoice.mode: "required"`.** Among Gemini's function calling modes, `ANY` was identified as the value that should match `"required"`.

**A server wants one tool call at a time.** The accepted `ToolChoice` offers no such switch. A `disable_parallel_tool_use?: boolean` field was taken out on Nov 10 because Gemini, unlike the OpenAI and Anthropic APIs, could not turn parallel calls off. Keeping the field would have meant multiple calls arriving unexpectedly, or failures and expensive retries until just one call came back. Its return was left to depend on Gemini gaining support.